Several HTTP libraries have piled up in the dependencies of a large PHP warehouse-management system. The developer adding a Claude-powered shift-handover writer would like to state in code exactly which one carries the gradually arriving text, instead of leaving it to automatic detection.

The Anthropic PHP SDK accepts such a client in its `streamingTransporter` request option. The value must be a streaming-capable PSR-18 client, one that follows the PSR-18 HTTP standard and returns the response body incrementally. A Guzzle client created with `'stream' => true` qualifies:

```php
use Anthropic\RequestOptions;
use GuzzleHttp\Client as GuzzleClient;

$myStreamingClient = new GuzzleClient(['stream' => true]);
$client = new Client(
    requestOptions: RequestOptions::with(streamingTransporter: $myStreamingClient),
);
```

The alias `GuzzleClient` keeps Guzzle's class apart from the SDK's own `Client`. When Guzzle is already the client that the SDK discovers, it is configured for streaming automatically and this step is unnecessary.